A person opening a shared Claude chat generally won't receive the documents that were uploaded into it, because the snapshot leaves attachments out and keeps them private. Coworkers are the case to watch. On a Team or Enterprise plan, people in the same organization might be able to open those files and carry the chat forward themselves, ending up with their own copy of the files if they do.